With a 6-minute wait on every turn, one triage session cost $20.36 USD on the 5-minute prompt cache, $2.61 on the 1-hour cache, and $2.50 on a 5-minute cache refreshed by keep-alive requests (`max_tokens: 0` calls on the unchanged prefix). When 10% of turns were paused, the three settings cost $4.16, $2.82 and $2.29. Only without pauses did the plain 5-minute cache come out lowest, at $2.18 against $2.66 and $2.23. These are Anthropic's per-session results for 20 issues on Claude Fable 5.2 at `high` effort.